Tom owns a garden-tools store and worries that saying "looks good" to a drafted email might also send money out of his account. The refund-request example in the ticket-deflector skill, part of Anthropic's Small Business plugin, treats these as two decisions. The owner first approves the draft reply to the customer. The PayPal refund waits for a second, distinct prompt, which in the sample data reads:

"Issue refund of USD 64.00 to Sarah M. (sarah.m@email.com) for transaction PP-3847-XXXX? Reply Y to proceed."

That prompt names the amount, the customer's name and email address, and the transaction ID, so Tom would see who is being paid, how much and for which order. The refund is issued only after the owner answers Y. Approving the wording of the email does not release the payment.